In the database schema for a solar-installation proposal writer, a developer stores "who pays for Claude" as a column on the individual user's row. A teammate objects: installers change staff often, and deleting that row would wipe the payment state for a whole company.

The teammate's model matches Linked billing, a beta feature of Claude Platform OAuth. When a customer links the developer's OAuth app, Anthropic creates a connection between the customer's Claude organization and a user profile, the record in the developer's organization that represents that customer. The customer's organization owns the connection. The person with the Admin or Billing role who approved it does not, so the connection stays when that person leaves.

The schema should attach the user profile to the installer company. A connection usually ends when the customer unlinks the app or the developer ends it in the Claude Console or through the API.